**Choosing the AWS account and Anthropic organization for zero data retention on Amazon Bedrock**

A company that offers zero data retention (ZDR) to its own customers, called end customers, through Amazon Bedrock makes two choices before requesting access: which AWS accounts get ZDR, and which Anthropic organization they link to.

*Which AWS account?* On Amazon Bedrock, ZDR applies to a whole account. After opt-in, everything the account sends to the models in AWS's program is covered, although that program might leave out some models that your terms cover. End customers who aren't eligible, and your company's own usage, therefore belong in a separate AWS account that stays out of the program. Skip any account that already serves end customers with Enterprise Frontier Safeguards, and ask your Anthropic account team before altering the retention mode of an account or project set up for that feature.

*Which organization?* Pick the Claude API organization that holds your user profiles. Get this right the first time, since you can't unlink an AWS account on your own. When the profiles live on Claude Platform on AWS, ask the account team how to get ZDR.

*No organization at all?* That can happen if you use Claude only through Amazon Bedrock. Before access is requested, your admin signs up for a free account at https://portal.anthropic.com, the Verification Portal, and chooses **Company or organization**. You create user profiles there afterward.

*Does the organization have Legacy ZDR?* If it does, and it also serves end customers on Claude Platform, accepting the terms enables ZDR on Claude Platform as well, in each workspace that lacks 30-day retention. Separate that traffic before anyone accepts.